**Q: Law&Company meant to take Claude beyond SuperLawyer into its other products too, correct?**

Correct, as a plan. At the time of Anthropic's case study, Law&Company intended to build on the success of SuperLawyer, its Claude-powered legal assistant, by extending Claude's capabilities across its product suite. Two products were named: LawTalk, the company's legal portal with 1.3 million monthly visitors, and Big Case, its legal information service. The case study describes these extensions as planned rather than completed. Behind the plan is Law&Company's view that AI is key to democratizing legal services in South Korea.